**Q: Who can upload and remove files, and who can just list them, on Claude Models on Google Cloud (Anthropic managed)?**

Uploading and deleting are limited to two of the three predefined IAM roles, Admin (`roles/claude.admin`) and User (`roles/claude.user`). Listing is open to those two and to Viewer (`roles/claude.viewer`).

| Action | Route | Permission | Roles |
| --- | --- | --- | --- |
| Create | `POST /v1/files` | `files.create` | Admin, User |
| Delete | `DELETE /v1/files/{file_id}` | `files.delete` | Admin, User |
| List | `GET /v1/files` | `files.list` | Admin, User, Viewer |

A caller with only the Viewer role can list files, but an attempt to upload or delete one ends in an HTTP 403 error from Google Cloud. A job that cleans up old files needs `files.delete`, so the smallest predefined role that suits it is `roles/claude.user`.